A data engineer keeps a project full of schema decisions and wants Claude in his reporting and pipeline projects to be able to consult it. He has been searching the reporting project's settings for a way to point at it and finds nothing.

With Claude Code Projects (public beta), the control lives in the project being read. At claude.ai/code or in the desktop app, he opens the schema project, goes to **Project settings > General**, and turns on **Let Claude access this project from elsewhere**. Turning the same setting off withdraws the access.

While it is on, Claude in all his other projects can read the schema project and can stop, rename, archive, or restore its threads. Claude Duet can access the project too. This access is available on Pro, Max, and Ultra plans and starts off for each project.